**I'm new to Claude Cowork. How do I get Claude working with the tools my team already uses, and does it then get into everything?**

Add a connector for each tool you want Claude to use. A connector lets Claude work directly with one of your systems, and Claude is more powerful when it can do that. It doesn't mean handing over everything: you control permissions and access. Because connectors are added tool by tool, you choose which systems are part of a task such as building a campaign brief in Claude Cowork.